No connection, an error reply, or a property with unexpected data: a .NET program using the Anthropic C# SDK sees a distinct exception in each case. Being unable to connect to the Claude API raises `AnthropicIOException`. Receiving an error response raises `AnthropicApiException`. Reading a response property that doesn't match its expected type raises `AnthropicInvalidDataException`. One `catch` clause can cover these and every other SDK exception, because they share the base class `AnthropicException`.

```csharp
try
{
    var message = await client.Messages.Create(parameters);
}
catch (AnthropicException e)
{
    Console.WriteLine(e);
}
```